**I've been rewriting my prompt all afternoon because Claude Opus 5.6 keeps shrinking a huge coding job to a fraction of it. I do have a small token budget set. Related?**

Very likely, and the budget is the first thing to change. When `task_budget` (Messages API beta, header `task-budgets-2026-03-13`) is clearly too small for the work, Claude Opus 5.6 may avoid starting what it cannot complete. That can look like declining the task, scoping it down aggressively, or stopping early with a partial result. A 20,000-token budget on a multihour agentic coding task is a typical mismatch.

Raise `task_budget.total` before debugging other parameters. Then size it against the real distribution of your task lengths rather than a fixed default.